The header `inline-tools-2026-09-15` turns on Claude's beta mid-conversation tool changes (offering and withdrawing tools between turns without editing `tools`) on four platforms: the Claude API, Claude Platform on AWS, Claude Models on Google Cloud (Anthropic managed) and Microsoft Foundry. Those four also accept `mid-conversation-tool-changes-2026-07-01`, but `inline-tools-2026-09-15` is the one to send where both work. Amazon Bedrock and Claude Models on Google Cloud (Google managed) are not on its list; on those two, only `mid-conversation-tool-changes-2026-07-01` enables the feature.